A wind farm operator's deployment script glues three texts together (company rules, maintenance team rules, turbine site notes) and writes the result to each Slack channel where Claude works.

Claude Tag already does that joining for the `instructions` setting, the guidance that Claude reads in every session. The value that applies in a channel combines every level's text, broadest first, with a blank line between texts:

```
<organization's Slack defaults text>

<workspace text>

<channel text>
```

The script can send only the site notes to the channel and the team rules to the workspace through the Claude Tag API, which is in beta for Claude Enterprise organizations only. An organization owner enters the company rules in the Slack defaults in claude.ai, since the API doesn't change that level. When no level sets instructions, the value is `null`.